**Q: We're short on time today. I heard we can skip the connector review in Claude for Manufacturing onboarding and come back to it without redoing everything. True?**

True. The connector options step of the `onboarding` skill, which reports connection routes for systems outside the four supported connectors, is deferrable. Saying "Later" ends the step. Each system then stays on the gaps list, the list of anything still missing from setup, marked "connector options not reviewed".

When you are ready, ask "what are our connector options". That request runs the step again on its own, so you can review the options separately from the rest of onboarding.